The Anthropic Terraform provider (`anthropics/anthropic`, in beta) and `ant apply`, a command in the Anthropic CLI, are two tools for managing Claude Managed Agents resources. The recommendation between them depends on the project's current tooling: where Terraform isn't already in use, `ant apply` is the recommended one. Anyone who does choose the provider should expect breaking changes during its beta.